**I'm new to this. We want Claude in Slack to check our status page, which has no login. What do I send?**

Add a domain entry to your Claude Tag bundle. A domain entry allows a service that needs no credential, or blocks a host. With the Claude Tag API (beta, Claude Enterprise plan), send a `POST` to the bundle's `domains` path:

```bash
curl -X POST \
  "https://api.anthropic.com/v1/organizations/claude_tag/bundles/$BUNDLE_ID/domains" \
  -H "content-type: application/json" \
  -H "x-api-key: $ANTHROPIC_API_KEY" \
  -H "anthropic-version: 2026-10-21" \
  -H "anthropic-beta: experimental-claude-tag-2026-10-21" \
  -d '{
    "match": {"hosts": ["status.example.com"]},
    "action": {"type": "allow"}
  }'
```

`match` names the host and `action` says what to do with it. To block the host instead, set `action.type` to `block`. If the channel's environment already allows the host, an allow entry limits Claude to the entry's methods and paths, which stops `POST` requests by default.